**Q: Is there a quick way to tell from a permission's name alone whether it only reads or might change something?**

Look at the part after the dot. Permissions for Claude Models on Google Cloud (Anthropic managed) have the short form `resource.verb`: in `messageBatches.cancel`, the resource is `messageBatches` and the verb is `cancel`. The read-only permissions are those with the verb `get` or `list`, such as `files.list` or `models.get`. Others, including `create`, `delete`, `update`, `cancel` and `countTokens`, fall outside the read-only group. A second property matters as well, namely where the check happens. Each permission is checked on a workspace or on the Anthropic organization. `files.list` is a workspace permission, whereas `usageAnalytics.list` is checked on the organization and comes only with `roles/claude.admin` among the predefined roles.